Usage, Cost, and Rate Limits were the three tabs that Anthropic added to the Developer Console on June 27, 2024. The last of them had a single stated purpose: it showed developers their current API rate limits. It was located at console.anthropic.com/settings/limits. The Usage and Cost tabs handled a different subject, namely API usage and billing for the Claude API.